Running AUS and fetching AUS history are the operations named by two tools available to Claude when it works on an nCino mortgage pipeline. The run operation corresponds to `ncino_mortgage_run_aus`, and the history operation to `ncino_mortgage_fetch_aus_history`. AUS appears only as the short form `aus` in those identifiers. Both tools are among the 22 listed for nCino Mortgage LO MCP, a Claude marketplace plugin for loan officers.